`discovery` is the JWKS type to give a federation issuer in Claude API Workload Identity Federation (WIF) when the Kubernetes issuer is publicly reachable:

```json
"jwks": {"type": "discovery"}
```

It takes the place of `inline`, the mode in which you supply the cluster's keys. Under `inline`, Anthropic does one thing with `issuer_url`: it compares the value with the `iss` claim of the JWT. It never attempts to reach that URL.